An oversized toolbox carries a risk in Claude API requests, because offering too many callable functions can confuse the model. A developer who has written definitions for `get_weather`, `search_database`, `send_email` and many others should therefore consider which of them the task at hand calls for before including them all. Keeping the selection narrow and centered on the job is the tool use practice of limiting the tool count.